**Deciding who fills each variable before inventing its value**

A policy document inserted by a retrieval system reads differently from a message typed by a customer, so realistic test data depends on where each template variable comes from. The Claude Cookbook's synthetic test data recipe (August 2024, Python, model `claude-sonnet-5-5`) has Claude work this out first: variable by variable, it states the likely production supplier and describes a realistic value, and only then writes the values. In the customer support example, this covered the variables DOCUMENTS and QUESTION. That advance reasoning appears in the output between `<planning>` and `</planning>` tags.